**Is each streamed batch item the message itself?**

*I expected `resultsStream()` in the Claude PHP SDK to hand me message objects, so I wrote `$entry->stopReason`. Apparently `$entry` is something else. What's on it?*

Each item from `$client->messages->batches->resultsStream($batch->id)` is a wrapper, and the message sits two levels down. The entry exposes `customID`, the ID that tells you which request it answers, and `result`, which holds the outcome. Inside `result`, `type` is `'succeeded'`, `'errored'`, `'canceled'` or `'expired'`. For a succeeded request, `result->message` holds Claude's response.

```php
foreach ($client->messages->batches->resultsStream($batch->id) as $entry) {
    $id = $entry->customID;
    if ($entry->result->type === 'succeeded') {
        $message = $entry->result->message;
    }
}
```

So the path you were after is `$entry->result->message->stopReason`.